Claude Duet, the proactive agent that Anthropic offers as a research preview, runs its approvals, logins and safety checks in the user's own cloud computer. Anthropic says this arrangement is why sensitive details stay private. The claim appears among the safety, security and privacy points that Anthropic makes for Claude Duet, alongside asking before sensitive operations.